**No refund after restoring Claude usage**

Charges already billed for extra usage in Claude remain in place, and the usage credit balance neither rises nor falls, when a user clicks "Reset for free" to restore usage. Someone who was billed for extra usage earlier and then redeems the offer gets usage back under the affected limit but no money back. That is how a limit reset works, the offer that eligible Claude plans are given from time to time.